**Q: I switched srt to `windows.backend: 'mxc'` and now `wrapWithSandboxArgv()` throws. How do I launch a command?**

That throw is expected. Under the experimental MXC backend of the Anthropic Sandbox Runtime (srt), the MXC SDK starts the process itself, so commands start with `SandboxManager.spawnSandboxed()` in place of `wrapWithSandboxArgv()`:

```typescript
const proc = await SandboxManager.spawnSandboxed('npm test', { cwd })
proc.stdout?.pipe(process.stdout)
proc.stderr?.pipe(process.stderr)
const { exitCode, timedOut } = await proc.wait()
proc.dispose()
```

The code spawns the command, pipes its two output streams, waits for `exitCode` and `timedOut`, and then disposes of the process object. To stop a command early, call `kill()`, which ends the command and everything it started.